Five-person on-call rotations costing $300K or more per year were what home care agencies ran just to fill last-minute call-outs, according to Victor Hunt. A sick call for a night shift meant a manager getting out of bed, searching the electronic medical record manually, phoning caregivers individually, and recording the whole process for Medicaid compliance. Hunt is CEO of Zingage, and Anthropic's case study presents this as the situation before his company's Claude-based agent platform was in use.